**I thought you had to go through Sales to get a BAA for Claude Enterprise. Is that right?**

No. HIPAA-readiness and a BAA (business associate agreement) are available on both kinds of Claude Enterprise plan: self-serve, which you purchase online at claude.ai/create/enterprise, and sales-assisted, which you arrange with Anthropic's Sales team. Eligible organizations can enable a HIPAA-ready configuration and accept the BAA from organization settings. Note the word "eligible": the organization has to qualify, whichever way it bought the plan. The stated reasons to contact Sales are different ones, namely needing invoicing, dedicated customer success management, or payment in a currency other than USD.